I'm a little nervous about running setup for the employment-legal plugin from claude-for-legal. If I describe our risk appetite badly on day one, am I stuck with that forever?

No. The orientation in the plugin's cold-start-interview skill says plainly, "Everything you answer can be changed later." According to that orientation, the plugin learns how you actually work, meaning your practice, your risk calibration and your house conventions, and writes it into a plain-text file that it reads from every time. That file is `~/.claude/plugins/config/claude-for-legal/employment-legal/CLAUDE.md`. To revisit one part of the interview, you can run:

```
/employment-legal:cold-start-interview --redo <section>
```